# How to resume Linked billing refreshes after a suspension ends

This procedure is for a back end that refreshes customers' OAuth tokens under Linked billing (Claude Platform OAuth, beta) and records a *hold* on each connection. A connection ties a customer's Claude organization to one of your user profiles. A hold means that the refresh token might have been used, and sending it again can end the customer's link.

The Python record looks like this:

```python
@dataclass
class ConnectionTokens:
    refresh_token: str = field(repr=False)
    access_token: str = field(repr=False)
    expires_at: int  # Unix seconds
    refresh_expires_at: int  # Unix seconds
    on_hold: bool = False
    hold_reason: str | None = None  # "lost" or "invalid_grant"
```

**1. Sort held connections by reason.** The end of a suspension releases only those whose `hold_reason` is `invalid_grant`. A `lost` hold stays.

```python
from dataclasses import replace


def after_suspension(tokens: ConnectionTokens) -> ConnectionTokens:
    if tokens.on_hold and tokens.hold_reason == "invalid_grant":
        return replace(tokens, on_hold=False, hold_reason=None)
    return tokens
```

Save the result to your secret store. In TypeScript, Java and PHP the fields are `onHold` and `holdReason`. In C# and Go they are `OnHold` and `HoldReason`.

**2. Build the next refresh from fresh inputs.** Read the client assertion, the JWT from your identity provider that authenticates your app, from its file again. Do this for every refresh. Leave the `scope` parameter out of the request.

**3. Store the new tokens with correct expiry times.** Add `expires_in` and `refresh_token_expires_in` to the moment you sent the refresh.

**4. Deliver the access token to any sandbox that uses it.** Your back end sends it over the channel that you built, and code running there as the agent's user writes it to the credentials file.